**Prompt caching with a compacted conversation**

Prompt caching works with the summary that on-demand compaction produces in the Claude API. On-demand compaction (beta, header `compact-2026-09-04`) returns a single `compaction` block, which goes first in `messages` and replaces the messages it summarizes. Setting `cache_control` on that block places a cache breakpoint after the summary. The block's `content` and `signature` must stay exactly as the API returned them, since changing either one leads to a 400 error.